A 30-second wait with no second attempt raised the average cost of a 5-issue triage session to $0.73 USD, compared with a reported $0.65 USD that leaves out the two sessions that were hit. At $0.73, the setting ran $0.20 USD above the 1-hour prompt cache. Only 3 requests out of 886 were dropped, and every one fell in the 45-minute-pause schedule. They were keep-alive requests, `max_tokens: 0` calls refreshing a 5-minute cache, sent by Anthropic's test client to Claude Fable 5.2.